**Q: What does a grade 4 science lesson from the `k12-lesson-plan-creation` skill look like, start to finish?**

It follows the grades 3–5 structure in the skill's science reference, part of Anthropic's k12-teacher-skills repository. There are six phases in a fixed order:

1. Launch Phenomenon, 5–10 minutes
2. Investigation, 15–20 minutes
3. Sensemaking Discussion, 10–15 minutes
4. Claim-Evidence-Reasoning Writing, 10 minutes
5. Model Update, 5 minutes
6. Exit Ticket, 3–5 minutes

The investigation gets the largest block, and it comes before discussion and writing. The reference describes grades 3–5 as a transitional band, where written Claim-Evidence-Reasoning begins alongside mechanistic models and simple data analysis.